**Design note: making a document assistant cache-friendly on the Claude API (TypeScript SDK)**

*Context.* The assistant sends the same long system prompt to `claude-opus-5-6` on many requests, so it uses prompt caching.

*Constraint.* The cache matches on the request's prefix, its leading content. Altering any byte in that prefix invalidates whatever comes after the altered position, so an edit early in the request discards more than an edit late in it.

*Decisions that follow from the constraint.*

1. The system prompt is frozen. It is a constant, `STABLE_SYSTEM`, with nothing interpolated per request.
2. If tools are added, they are sent in a deterministic order.
3. Volatile content is placed on purpose. The user's question goes in `messages` and stays out of the system text.

*Caching mode.* We use automatic caching, the recommended option. A single top-level `cache_control: { type: "ephemeral" }` caches whichever cacheable block comes last in the request. Because no individual block has to carry a marker, `system` is passed as a string.

```typescript
import Anthropic from "@anthropic-ai/sdk";

const client = new Anthropic();
const STABLE_SYSTEM = "You are an expert on this large document...";

const response = await client.messages.create({
  model: "claude-opus-5-6",
  max_tokens: 16000,
  cache_control: { type: "ephemeral" }, // auto-caches the last cacheable block
  system: STABLE_SYSTEM,
  messages: [{ role: "user", content: "Summarize the key points" }],
});
```

*Check.* We log `response.usage.cache_read_input_tokens`. A zero across repeated requests with an identical prefix means something is silently invalidating the cache.